**I just set up an organization in the Claude Console. What do I do next to start calling the Claude API?**

Add usage credits to your organization's balance. Usage credits are the funds that you buy for the account, and both the Claude API and Workbench need them before you can use either one. Adding credits has a short sequence: you provide some additional information about your organization and your use case, you enter payment details, and you fund the account. After the credits have been purchased, the Claude API is ready to use, including in a commercial application.